Getting an on-call agent to recognise patterns and follow its team's conventions is the goal of Part 3 of Anthropic's "Ship Your First Managed Agent" workshop. That part gives the SRE Agent, the agent behind the dashboard of a fictional e-commerce stack, two kinds of memory store: team history and a notebook of its own. Among the workshop's seed files is a short list of team rules for writing up incidents. The list sits in the anthropics/cwc-workshops GitHub repository, inside the workshop's folder, at `memory-seed/postmortem-conventions.md`.